**I'd expect the Claude Tag API to drop dead plugins from a Bundle read automatically. Am I right that everything listed is live?**

No. Get Bundle Plugins reports what the Bundle holds and says nothing about whether each plugin loads. Besides working plugins, the list can include three kinds of entries:

- Plugins hidden from members after they were added
- Plugins that no longer load because they were deleted, withheld by content scanning, or hidden along with their marketplace
- Entries saved through claude.ai that aren't plugin IDs

You can include any of these unchanged in `plugin_ids` when you call Update Bundle Plugins. Leaving one out removes it, and a removed plugin can't always be added back. This applies to the beta Claude Tag API for Claude Enterprise organizations.